**Passing a message response back in request params (Python SDK)**

Reusing a message that the Claude API returned by placing it in the params of a request became allowed in the Anthropic Python SDK on 2024-02-13. The release that permitted it, version 0.16.0, had one other listed feature: it marked the general availability of the Messages API.